A missing connection guide does not prevent a service from being connected to Claude Tag. The condition is that the app has an API. If it does, an admin has two routes for adding it: as a custom connector or as a custom MCP server. Details on which credential types exist and which form fields to fill in are found on the Connect a custom service page.